A running result, in the Claude API's async tools, is the immediate `status: "running"` answer to a slow tool call, and a late result is the one your code sends for that call afterward. Both kinds pass the prefix check of preserved thinking, so the two features can be used in one conversation. The check can still fail when you make certain edits to the history, for example adding the wait tool entry. What a failed check leads to is not the same on every Claude model.